**Did Zapier really get a homepage draft out of Claude Cowork in around a quarter of an hour?**

Yes, in the case Joe Stych described. Zapier's Head of Product Marketing said he had a shareable draft in about 15 minutes and could keep doing other things while it ran. Claude navigated to the live page in Chrome, identified the core page modules, and produced an HTML mockup of a revised homepage aligned to the new positioning. Stych shared it with Zapier's CMO and CEO for iteration. It was a draft, with enough fidelity to evaluate copy direction and page structure before deeper production work.